**Structured outputs don't signal completion of async work**

Structured outputs give an application JSON responses that follow its schema, and the Claude Messages API supports them with async tools. A JSON response is not proof that the task is complete, because Claude can end its turn while an async call is still running. Either of two safeguards handles this. The schema can include a field stating whether the work has finished, or the application can consult its own record of running calls before accepting the response as final.